The first line of Claude code in a library-catalogue app refuses to compile. Its author, working in Java, declared a variable for the object that sends requests and went looking for its class among the message types in `com.anthropic.models.messages`. Nothing there matched.

In the Anthropic Java SDK, the client has its own packages, separate from the request and response models. The two client types are `AnthropicClient` and `AnthropicOkHttpClient`, and the import prefixes that hold them are `com.anthropic.client` and `com.anthropic.client.okhttp`.

```java
import com.anthropic.client.*;
import com.anthropic.client.okhttp.*;
```

With these two imports, both client names resolve. The request classes that the catalogue app needs next, such as `MessageCreateParams`, come from a different place: `com.anthropic.models.messages` for calls made through `client.messages()`.